**Startup log says `risk_detection.serve stays off`. Self-hosted Managed Agents. Why?**

That line points to how the server handles tenants. Risk detection, the feature that reviews agent sessions and flags risky ones, is off on a self-hosted Managed Agents server in either of these setups:

- The server is set up for several tenants.
- The server is set up to reject calls that have no workspace.

In both cases, the startup log contains `risk_detection.serve stays off`, and the feature doesn't appear in the console.

One more setup has the same visible effect: risk detection is also off when the server uses your own authorization service. Check whether your deployment does that too.